**What follows `otlpContentCapture`**

`otlpContentCapture` is a managed configuration key, deployed to a user's device, that selects the content carried by Cowork monitoring events on Team and Enterprise plans. Cowork sessions that run on the device follow it. Cowork sessions that run in the cloud and start from Claude Desktop on that device can follow it too. A chat in the unified Claude experience does not follow the key and goes by the organization's **Content capture** checkboxes.